**Projects in a Claude Desktop on 3P export**

An export from Claude Desktop on third-party (3P), which saves a user's data to a zip file for import on a new device, moves projects, but they need follow-up. On the new device, the user accepts each project's instructions on that project's page. To use a project's files in Chat, the user also adds the project's folder again.